The Compliance API path `/v1/compliance/apps/chats/files/{file_id}/content` downloads a file listed in a chat message's `files` array. It is available to Claude Enterprise organizations and needs a Compliance Access Key with the `read:compliance_user_data` scope. With curl:

```bash
curl --fail-with-body -sS \
  "https://api.anthropic.com/v1/compliance/apps/chats/files/{file_id}/content" \
  -H "x-api-key: $ANTHROPIC_COMPLIANCE_ACCESS_KEY" \
  -H "anthropic-version: 2026-10-21" \
  --output "name.pdf"
```

When the ID comes from `generated_files`, change `files` in the path to `generated-files`.